# Decision guide: equipping a subagent in the Python Agent SDK

`AgentDefinition` configures a subagent in code. The optional fields below control what that subagent can use. Find your need, then set the matching field.

**You know exactly which tools the agent should have.** Put their names in `tools`. Without this field, the agent inherits every tool available to subagents.

**The agent should keep most tools and lose a few.** Name the unwanted ones in `disallowedTools`, which removes them from the agent's tool set. Patterns at the level of a whole MCP server work too:

| Entry | Effect |
| :- | :- |
| `mcp__server` | Removes every tool from that server |
| `mcp__server__*` | Same result as above |
| `mcp__*` | Removes every MCP tool, whatever the server |

**The agent needs an extra MCP server.** Use `mcpServers`. Entries are added to any servers the agent inherits, and each one is either a server name or an inline `{name: config}` dict.

**The agent should run on a particular model.** Set `model` to an alias such as `"sonnet"`, `"opus"`, `"haiku"` or `"inherit"`, or to a full model ID. If you have no preference, omit it, and Claude Code chooses according to the subagent model order.

**The agent should begin with certain skills in context.** List the skill names in `skills` to preload them at startup. This is not an allowlist: a skill left off the list can still be invoked through the Skill tool.

**The agent needs a memory source.** Set `memory` to `"user"`, `"project"` or `"local"`.

```python
from claude_agent_sdk import AgentDefinition

searcher = AgentDefinition(
    description="Finds usages of a function",
    prompt="Locate and report every call site.",
    tools=["Read", "Grep", "Glob"],
    model="haiku",
    memory="local",
)
```